**My upgrade bot fetches Claude's migration guide once and comes back with a list of links. What step am I missing?**

A second fetch. The Migration Guide page on Claude Platform is an index of per-model migration guides:

`https://platform.claude.com/docs/en/about-claude/models/migration-guide.md`

Have the bot work in two stages. First it reads the index to see which per-model guides exist. Then it picks the guide for the target model, meaning the Claude model that you are moving to, and fetches that one. Tell the bot the target model up front so that it can choose. If you need that model's current ID as well, the Models Overview page lists it at `https://platform.claude.com/docs/en/about-claude/models/overview.md`.